# True or false: five assumptions about Inference hooks input

Test these statements against what Anthropic sends to an AI security server, the HTTPS service that returns allow or deny verdicts for Inference hooks in Claude Enterprise organizations.

**"Denying is the safe response to a content block type I have never seen."**
False. Such a block is a forward-compatible addition. Its only guaranteed field is `type`. Your policy is free to look at whatever else the block contains, but the unfamiliar type must not be the reason for a rejection.

**"I can validate `source.application` against a fixed enum."**
False. The field names the Claude product and is an open string. You will commonly see `claude-ai`, `claude-code` and `cowork`, plus `config-test` on connection tests and on automatic circuit-breaker recovery checks. More values may be added, and an unknown one must not cause a rejection.

**"A frame that says `claude-code` proves where the request came from."**
False. `source.application` and `source.client` can both depend on what the app says about itself, and Anthropic doesn't verify that. They are advisory routing metadata, so a security-critical decision needs more support than these two fields.

**"No `groups` value means the user has no groups."**
False. Null or absent `actor.groups` means membership is unknown, which calls for its own default policy. It happens whenever `actor.id` is null, as on a connection test and many Claude Tag requests, and when Anthropic's group lookup fails.

**"Two consecutive entries in `messages` can have the same role."**
True. If every block in a turn is excluded from the transcript, the whole turn disappears, so `user` and `assistant` entries don't strictly alternate.